**`POST https://auth.claude.com/v1/oauth/par`**

This endpoint accepts the pushed authorization request for Linked billing, a beta feature of Claude Platform OAuth. The request is a JSON POST that passes the approval's details from your back end instead of through the browser, and the response contains a `request_uri`. No Anthropic SDK covers `auth.claude.com`, so call it over HTTP. In Python, `httpx2` comes with the Anthropic SDK. Here `body` is your dictionary of request fields:

```python
import httpx2

response = httpx2.post(
    "https://auth.claude.com/v1/oauth/par", json=body, timeout=10
)
request_uri = response.json()["request_uri"]
```